**An issuer registered by zero or several tenants**

Suppose a signed JWT reaches a Claude connector's authorization server, the server has only `iss` to go on, and two customer workspaces have registered that issuer. The assertion must be rejected, just as it must be when nobody registered the issuer. Lookup by `iss` is the fallback. A server that uses tenant IDs takes the workspace named in `aud_tenant` whenever that claim is present. Finding this single workspace comes before the validation checks for an identity assertion in Enterprise Managed Auth, which Claude Team and Enterprise plans offer.